**Retry: a no-token option in Resumable Messages**

Retry is one way to recover an unfinished turn in Resumable Messages, a Claude Platform beta, when the latest response left no usable resumption token. You send an earlier resuming request again, with the token and the blocks that it carried, and you discard the responses that came after it. The option is available only until that earlier token expires. Server tools can run again as a result.